The ip-clause-review skill of Anthropic's ip-legal plugin treats the side question, meaning whether the company is granting IP rights, receiving them or both, as something to establish for every document. It is not a one-time setup answer. The skill's example is an in-house counsel who is on the "receiving" side while reviewing an employment agreement and on the "granting" side while reviewing an out-license the same day. Between those two reviews the posture inverts.